**Tracing a turn back to the request that caused it**

Three kinds of Managed Agents requests can start a turn, and in OpenTelemetry each one's span becomes the turn's parent. Raising or removing the session budget puts the turn under `anthropic.sessions.update`. Creating a session with `initial_events` puts it under `anthropic.sessions.create`. Sending an event, `user.message` for instance, puts it under `anthropic.sessions.events.send`; when multiple messages are read in one turn, the earliest message's request is the one used. The child in each case is the Claude API's `anthropic.session.turn` span.